**We'd like Claude to look at the screen and work in apps for a few of our people. Is there a role permission for that? I can't find one in our org yet.**

The capability is Computer use (beta), part of custom roles on Claude Enterprise plans. It lets Claude see the screen and use the apps that the user allows. It is rolling out to organizations gradually, which may be why yours doesn't show it.

Computer use works in Chat and Cowork unified, the new experience that combines chat and Cowork, and in Claude Code. Within Claude Code, it covers the Code tab in Claude Desktop and the terminal on a Mac. Grant it in a custom role assigned to the group that needs it.